**I thought members couldn't see their usage breakdowns unless we opted in. Nobody here enabled anything, so why can they?**

No opt-in is needed. Member analytics, the setting that lets members view the hourly view and usage breakdowns in Settings > Usage, has been on by default since July 11, 2026 for Claude Enterprise organizations on usage-based billing. If you'd rather users didn't see those breakdowns, someone has to switch the toggle off. Owners, Primary Owners, and custom roles with the Billing permission set to "Can manage" can do so, and the change covers the whole organization. Users will still see their spend this month, any spend limits, and their signed-in devices.